**Q: I'm building my first Zoom bot on Windows, and I'd like it to enter a meeting without logging in. Which fields do I have to fill in, and where do they live?**

The join example in the Zoom plugin's zoom-meeting-sdk-windows skill (anthropics/knowledge-work-plugins) does it in two parts. It sets `userType` on the `JoinParam` to `SDK_UT_WITHOUT_LOGIN`, then takes a `JoinParam4WithoutLogin` reference to `joinParam.param.withoutloginuserJoin` and fills five fields on it.

```cpp
JoinParam joinParam;
joinParam.userType = SDK_UT_WITHOUT_LOGIN;

JoinParam4WithoutLogin& params = joinParam.param.withoutloginuserJoin;
params.meetingNumber = meetingNumber;
params.userName = L"Bot User";
params.psw = password.c_str();
params.isVideoOff = false;
params.isAudioOff = false;
```

The meeting number is passed into the example's `JoinMeeting` function as a `UINT64`. The `userName` is a wide string, hence the `L` prefix. The password is a `std::wstring`, and `psw` receives its `c_str()`. Both `isVideoOff` and `isAudioOff` are set to `false` in this example.